The maintainer of an internal automation system at a logistics firm has written thousands of lines of support code around a language model. He wonders which of those jobs newer models can handle themselves.

Anthropic's Code w/ Claude 2026 event included a session on this question, titled "The expanding toolkit". Its description uses the word scaffolding for the supporting machinery built around a model, and it says: "Over the last year, capabilities that used to require heavy scaffolding have moved into the model". It names four: reliable tool use, context management, writing and running code, and computer use, and it adds "and more", so the list is not exhaustive. The claim belongs to the session description and covers the year before the session. The maintainer can compare his support code against those four areas and watch the recording on claude.com.